Before a marketing agency's staff add anything new to Claude, their IT lead, Emeka, likes to know what comes in the package and what outside service it talks to. A colleague has asked to install something for handling Bing search data, and Emeka wants a plain inventory.

For Bing Webmaster Tools by Markifact, the Claude marketplace listing shows three included items. The first is Markifact, a connection to `api.markifact.com`. The second, `bing-webmaster`, works in Bing Webmaster Tools through Markifact. The third, `getting-started`, teaches how to use the Markifact plugin and is meant for onboarding or guidance on its workflow. Emeka's inventory therefore records one connection, to `api.markifact.com`, plus two named components, one for the Bing work and one for learning the plugin.